Gareth looks after the network for a mid-sized software shop. A developer has asked him for an address that can receive test replies from remote runners, and Gareth assumes he must stand up a new service and open it to the internet.

Neither step is required. When testing a Claude Code self-hosted environment (public beta on Team and Enterprise plans) with runners on separate infrastructure, a Stop hook on the runner POSTs each turn's final reply to `$E2E_REPLY_URL/$sid`, where `$sid` is the session ID. The hook runs on your own infrastructure, so the endpoint only needs to be reachable from your runners.

The receiving side can be anything that accepts the POST and holds the reply until the test asks for it. A small HTTP listener inside the CI job works, and so does a webhook receiver the team already runs. Gareth points `E2E_REPLY_URL` on the test runners at their existing receiver.